Connected app suggestions are part of how connectors work in Claude. A connector links Claude to an outside app or service, and once an app has been connected, Claude can bring it into a conversation on its own when the app fits what the user is asking for. The user doesn't have to name the app every time. The condition is that the app has already been connected.